**Timeline of an inquiry on the claude-for-manufacturing intake form**

Chain 1 of the claude-for-manufacturing plugin runs from a request for quote (RFQ) to a quote. The intake form that `customer-inquiry-intake` emits records the inquiry's progress in these stages.

1. **Constraint check.** If this check ends the sequence before any questions are drafted, the required boolean `hard_disqualifier_stopped` is true.

2. **Questions drafted.** Otherwise, any questions for the customer go into `open_questions` in the form of a sendable email rather than a list of field names.

3. **Questions sent.** The estimator reports having sent them, and `questions_sent_at` and `questions_sent_by` record when and by whom. These fields are required once Gate 1 is passed, and they start the stale clock.

4. **Waiting.** `paused_at_step` holds the Chain 1 step where the inquiry waits and is null while it runs. Whenever it is set, `waiting_on` must name who or what, for example *"Example Valve: answers to questions 2 and 5"*.

5. **Going stale.** `inquiry_state` can be `open`, `stale` or `superseded`, and a `stale` inquiry needs `stale_since`. The intake skill never writes `closed` or `declined` in this field.

6. **Answers arrive.** Each one enters `answers_received` with its date and `source_ref`. Answers revise the inquiry already on file and never start a new one.

7. **The estimator rules.** `bid_decision_state` begins as `draft`, because the skill's recommendation always does. Only an estimator changes it to `confirmed` or `declined`, and Chain 1 gates on it before the handoff to `quote-build`.

Throughout, `gates_passed` lists every gate cleared, each with `gate` (1 to 4), `by` and `at`. An entry for Gate 3 also names its `lines` and `revision`, and covers nothing beyond them.